**Q: A teammate says any Claude model with `max` effort must also have `xhigh`, since `xhigh` is the lower level. Right?**

Not quite. Three models accept `max` without accepting `xhigh`: Claude Mythos Preview, Claude Opus 4.6 and Claude Sonnet 4.6. On those, the step above `high` is `max`.

Your teammate's rule does hold for Claude 4.7 and later models, which support both levels of the effort parameter (the control for how many tokens Claude spends on a response). Those two groups are the complete list for `max`: a model that is neither Claude 4.7 or later nor one of the three named above doesn't support it. Code that picks a level per model should treat `max` and `xhigh` support as separate checks.